Whenever a moving-company estimator logs any miss reason together with zero cached reads, a script files a ticket saying the prompt was modified. Several tickets lead nowhere.

The script treats every reason from cache diagnostics (the Messages API feature that compares consecutive requests) as a finding, but two values of `cache_miss_reason.type` mean that no comparison was produced:

- `previous_message_not_found`: no stored fingerprint exists for the supplied `previous_message_id`. This is not evidence that the request changed.
- `unavailable`: diagnostic information was not available, and the request was processed normally.

Neither type can be interpreted together with `usage.cache_read_input_tokens`, so the script should leave them out of that pairing and file "prompt modified" tickets for the `*_changed` types. For the first type, include `diagnostics` on every turn, stay in one workspace and keep turns close in time. For the second, hold prompt-affecting parameters such as `tool_choice` and `thinking` constant.